`getStatelessWalletsPositions` is a TRES GraphQL query that returns current DeFi positions. The `tres-asset-balance-validation` skill in the TRES Finance plugin for Claude Code lists two required parameters: `walletIdentifiers`, an array of wallet addresses, and `platform`, an enum value such as `ETHEREUM`, `POLYGON` or `ARBITRUM`. The skill's example also sets `application`, without which results are empty:

```graphql
query {
  getStatelessWalletsPositions(
    walletIdentifiers: ["0x..."],
    platform: ETHEREUM,
    application: "aave-v3"
  ) {
    walletIdentifier
    displayName
    positionType
    platform
    children {
      symbol
      amount
      assetIdentifier
      fiatValue
    }
    fiatValue
    id
  }
}
```